**`strict: false` on a marketplace plugin entry**

Setting `strict: false` on a plugin entry in a Claude Code `marketplace.json` turns overlapping components into a conflict. If the plugin has a `plugin.json` and the entry declares one or more of `commands`, `agents`, `skills`, `hooks`, `outputStyles`, or `themes`, the plugin fails to load with `Plugin <name> has conflicting manifests: both plugin.json and marketplace entry specify components`. An entry with no component fields, like the one below, causes no conflict, and `plugin.json` is the manifest just as with `strict: true`.

```json
{ "name": "formatter", "source": "./plugins/formatter", "strict": false }
```